Every week a newsletter editor turns each article into the same three things: a headline, a summary and a social post. Her developer put a planning LLM in front of the job to decide what to produce, and it keeps arriving at that same list.

The planning step belongs to the orchestrator-workers pattern, where an orchestrator LLM chooses subtasks at runtime and delegates them to worker LLMs. Its key difference from simple parallelization is that the subtasks come from the specific input. When they never vary, that flexibility goes unused. The Claude Cookbook's Python recipe of December 19, 2024 recommends pre-defined parallelization for tasks whose subtasks are always the same. The developer should define the three subtasks up front and drop the orchestrator, keeping orchestrator-workers for jobs where the best subtasks depend on the input.